`resolved_by` on a spend limit increase request in the Claude API (beta) identifies who approved or denied the request. It is nullable and has two variants. `BetaSpendLimitUserActor` is a user within the organization, and `BetaSpendLimitScopedAPIKeyActor` is a scoped Admin API key acting on the organization's behalf. In the user variant, `name` and `email_address` are null if the underlying account is unavailable or has been deleted, while `deleted` is true only for accounts that were deleted.